**Three ways out of the tool runner's loop**

Anthropic's SDKs for the Claude API offer a beta helper, the tool runner, that manages the exchange in which Claude asks for a tool and the application answers. The runner is an iterable whose items are messages from Claude. On every pass it looks at Claude's message for a tool use request. When there is one, it runs that tool, returns the result to Claude automatically, and yields Claude's next message. The application only writes the loop.

That loop can end in three ways.

1. *Claude finishes.* A message with no tool use ends the run without any action from the caller.
2. *A cap is reached.* The runner stops at `max_iterations`, but only when the developer has set it. The name is `maxIterations` in C# and PHP, `.maxIterations()` in Java and `MaxIterations` in Go.
3. *The caller leaves.* A plain `break` statement works at any iteration, even while Claude is still requesting tools.

Iterating is the right choice when the intermediate messages matter. When they don't, the caller can run the conversation to its end and take the last message directly. Java is a special case, because its SDK has no `until_done()` shortcut. Java code exhausts the `BetaToolRunner` and keeps whichever message arrived last. In this example, `getWeather` and `calculateSum` are `BetaRunnableTool` objects defined earlier:

```java
AnthropicClient client = AnthropicOkHttpClient.fromEnv();

BetaToolRunner runner = client.beta()
    .messages()
    .toolRunner(MessageCreateParams.builder()
        .model(Model.CLAUDE_OPUS_5_6)
        .maxTokens(1024)
        .addUserMessage("What's the weather like in Oslo? Also, what's 8 + 31?")
        .addTool(getWeather)
        .addTool(calculateSum)
        .build());

BetaMessage finalMessage = null;
for (BetaMessage message : runner) {
    finalMessage = message;
}
```

Each pass overwrites `finalMessage`, so the variable holds Claude's last message once the `for` statement completes.